**Decision guide: which tasks suit Claude Cowork, judging by Airtree's experience**

These questions are drawn from what Jackie Vullinghs, Partner at the venture capital firm Airtree, told Anthropic. They reflect one firm's view.

**Is the task routine, with a narrow and explicit scope?** Vullinghs said such tasks, like meeting preparation, are where Cowork had the most impact. Airtree's board meeting preparation Skill (a Skill automates a routine task) shows the pattern. Its inputs are defined: board materials in the portfolio company's Google Drive folder, Slack references and updates, web coverage of competitors and market developments, and public market comparables in the competitor set. The comparison it makes is also defined, since it cross-references those inputs against the previous board preparation to track changes, commitments and outstanding items. Marketing reporting is another case. The team supplies CSVs of platform results, which are used to fill the reporting dashboard and share key insights such as month-over-month comparisons, and it reported saving two hours a month.

**Does the task rest on judgment, conviction or a founder relationship?** These define great venture investing and will always be human, in Vullinghs's view. AI's value in a workflow like Airtree's lies in protecting the time and space for judgment, not in replacing it.

**Will the tool cover one step or the whole workflow?** Airtree explored various AI and automation tools for a year before adopting Cowork. Vullinghs noted that seats and subscriptions quickly add up, especially for tools used at only one step rather than end to end.

**Must the team change how it works to fit the tool?** Airtree did not want to retrofit its work around a new product. According to Vullinghs, Cowork meets the team in Google Docs, Granola and Slack, where it already works.